Keeping both width and height at or below 3,000 px, or holding a request to at most 20 image and document blocks, avoids a specific rejection on every platform that serves Claude. Once a single API request passes 20 images, each of them is held to a tighter per-image dimension limit. Anything over it is refused with an `invalid_request_error` whose text gives the current pixel limit and refers to "many-image requests".